**Code review: a ported event loop that lost its hook and misses refusals**

A pull request ports a Python Claude Agent SDK app to Claude Managed Agents (beta). The old app checked tool arguments in a `PreToolUse` hook. The new loop reads:

```python
for event in stream:
    match event.type:
        case "agent.custom_tool_use":
            result = get_weather(**event.input)
            client.beta.sessions.events.send(
                session.id,
                events=[
                    {
                        "type": "user.custom_tool_result",
                        "custom_tool_use_id": event.id,
                        "content": [{"type": "text", "text": result}],
                    }
                ],
            )
        case "session.status_idle":
            break
```

**Handler placement is correct.** Custom tool handlers belong in the event loop as replies to `agent.custom_tool_use`.

**The argument check is gone.** Hooks are among the SDK features that become the client's job after migration, along with plan mode, output styles, slash commands and `max_turns`. The client receives each `agent.custom_tool_use` event before it answers, so the `PreToolUse` logic should run just ahead of `get_weather`, and any `PostToolUse` logic after it.

**Built-in tools need a separate control.** If the agent later gains the tools that run inside the sandbox, this branch won't review their calls. Set `permission_policy: always_ask` to inspect all of them. Choosing `auto` isn't equivalent, because calls that the server evaluates as safe go ahead without reaching the client.

**Refusals are ignored.** The `session.status_idle` branch should count the turn as refused when either `stop_details` or `stop_reason` has the type `refusal`. A refusal that carries no details can resemble a normal end of turn.

**Before merging:** confirm that any local files the agent reads are uploaded through the Files API and mounted as `resources`, and run a test session ahead of production traffic.